A coding agent on `claude-opus-5-6` might need the built-in tools for running commands and editing files, yet have no use for fetching URLs. In Python, that setup comes from including the Claude Managed Agents (beta) toolset and marking `web_fetch` with `"enabled": False`. The whole configuration is handed to `client.beta.agents.create`:

```python
agent = client.beta.agents.create(
    name="Coding Assistant",
    model="claude-opus-5-6",
    tools=[{
        "type": "agent_toolset_20260401",
        "configs": [{"name": "web_fetch", "enabled": False}],
    }],
)
```